**Anthropic Interviewer: what it is and what happens to December 2025 responses**

Anthropic Interviewer is a research survey tool. It runs on three Claude plans: Free, Pro and Max. It is not currently available for Anthropic's commercial products, a group that includes Claude for Work and the Anthropic API.

The description of how interview data is handled depends on when a session was completed. The Anthropic Privacy Center has one article for sessions completed in December 2025 and a separate article for sessions completed after March 23, 2026. The terms on this page are the December 2025 terms, so a participant whose session was completed after March 23, 2026 should consult the later article instead.

For a session completed in December 2025, Anthropic uses the participant's survey responses for three purposes:

1. To conduct research.
2. To improve Anthropic's models and services.
3. To publish Anthropic's results.

These uses take place in accordance with how Anthropic uses Feedback data.

Retention is limited as well. The contents of a December 2025 interview are stored in Anthropic's secured back-end for up to 5 years. The words "up to" make five years the maximum storage period.

In brief, a Claude Free, Pro or Max user who finished an Anthropic Interviewer session in December 2025 gave responses that serve research, model and service improvement, and publication, and the interview contents are held for no longer than 5 years.